**Teaching quotation by example: a lesson in prompting Claude Fable 5.1**

Summaries mix two kinds of text: the writer's own wording and phrases borrowed from a document, which belong in quotation marks. Compared with Claude Fable 5, Claude Fable 5.1 is more likely to reproduce passages of a document it is summarizing without marking them as quotations. The remedy is a demonstration: a single complete example of a correct response, placed in the system prompt of the Claude API request.

The example has three parts inside an `<example>` tag:

- `<user>` holds the request, such as comparing how two newspapers covered a bridge closure.
- `<response>` holds the model answer. It reports each outlet's coverage in reworded indirect speech and marks just one short phrase, such as "entirely foreseeable," as a quotation.
- `<rationale>` explains why the answer is correct: it is organized around agreement and difference, every claim but the marked phrase is reworded, and it remains specific and complete.

An example response may open with lines standing for tool use, such as `[web_search: Harbor Bridge closure Coast Dispatch]`. Replace `web_search` with the name of the tool your application actually provides. The model then treats those lines as templated tool output, not as literal text it should emit.

Timing matters when adding the example to a live product. Changing the system prompt mid-session fails the prefix check, the API's requirement that everything before a thinking block be unchanged, and it invalidates the prompt cache from the changed point onward. Put the example in the system prompt of new conversations. For conversations already running, change instructions with a mid-conversation system message and leave `system` as it is.